A research assistant for museum curators has a tool that returns long catalogue records. The developer wants to strip the markup from each record and mark the result for prompt caching before Claude receives it. He believes the SDK's automatic loop sends tool output untouched, and is ready to rewrite the agent by hand.

No rewrite is needed. The Claude SDK tool runner (beta; Python, TypeScript, Java, Go, Ruby, PHP and C#) executes tool functions and returns their results to Claude, and it lets code mutate a tool result before that result goes back. Both of his changes are covered: he can add `cache_control` to the result for prompt caching, and he can transform the output to remove the markup. Result modification is a helper feature of the SDK, so the agent stays on the runner and the edit happens between tool execution and the next API call.